Factory technicians talk to a machine-maintenance assistant for an entire shift, and answers get worse as the conversation grows. The developer, who deploys Claude on Microsoft Foundry (hosted on Azure), wants older messages folded into a concise summary without building that step himself.

Threshold compaction fits. Once input tokens reach the trigger, 150,000 by default and no lower than 50,000, the API summarizes older context during the request. On this platform it is in beta through the Messages API for seven models:

- Claude Opus 5.5, Claude Opus 5 and Claude Opus 4.8
- Claude Sonnet 5.6, Claude Sonnet 5.5 and Claude Sonnet 5
- Claude Haiku 5.5

He selects one of these, sends the beta header `compact-2026-01-12`, and puts a `compact_20260112` edit in `context_management.edits`.